**`include_archived` query parameter**

`include_archived` is an optional boolean query parameter on the Claude API's List Service Accounts endpoint, `GET /v1/organizations/service_accounts`. It controls whether archived service accounts appear in the results. The default is false, so they are left out unless the request sets `include_archived=true`. The endpoint requires an OAuth access token with the `org:admin` scope and does not accept Admin API keys.

```
GET /v1/organizations/service_accounts?include_archived=true
```